Two musicians each want a code-generated album cover and ask whether using the same tool means their covers will resemble each other.

The algorithmic-art skill, part of Anthropic's anthropics/skills repository, answers directly: "Every artwork should have unique parameters and algorithm!" The algorithm is the p5.js code that draws the piece, and the parameters are the values a viewer can adjust.

Both covers would start from the template `templates/viewer.html`, and some of it stays the same for every piece, such as the layout, the branding of the interface and the seed controls. The skill explains that these fixed parts exist to provide a consistent user experience, and that everything else expresses the unique vision. The musicians would share a familiar interface, while Claude is directed to give each cover its own algorithm and its own set of parameters.